**How long can one call take? A time calculation for PHP apps on the Claude API**

A help-desk application written with the Claude API PHP SDK has two kinds of work: short ticket summaries that a user waits for, and a nightly report that can run longer. The team wants to know the worst case for each.

The SDK retries an attempt that times out, so the timeout is a per-attempt figure. Total wall-clock time can reach the timeout multiplied by (`maxRetries` + 1), plus backoff, meaning the pauses between attempts. `maxRetries` defaults to 2, which gives three attempts. With an 8-second timeout on the HTTP client, a summary can therefore take 24 seconds plus backoff before the call throws `Anthropic\Core\Exceptions\APIConnectionException`.

These settings aren't arguments of `new Client()`, which has no `timeout:` or `maxRetries:` parameter. They go in `requestOptions:`, and that argument is accepted both by the constructor and by individual methods such as `create()`. The nightly report can use its own values on the call:

```php
use Anthropic\Client;
use GuzzleHttp\Client as GuzzleClient;

$client = new Client(requestOptions: [
    'transporter' => new GuzzleClient(['timeout' => 8.0]),
]);

$report = $client->messages->create(
    model: 'claude-opus-5-6',
    maxTokens: 1024,
    messages: [['role' => 'user', 'content' => 'Summarize the open tickets.']],
    requestOptions: [
        'transporter' => new GuzzleClient(['timeout' => 60.0]),
        'maxRetries' => 1,
    ],
);
```

Two attempts of 60 seconds put the report's ceiling at 120 seconds plus backoff.

This arithmetic doesn't bound a streamed reply. On `createStream()`, the timeout covers only the wait until the response starts. A stream that stalls partway through needs `'read_timeout'` on the Guzzle client as well, and the resulting error is raised by the HTTP client, not by the SDK.